A materials engineer has gathered ratings for two candidate alloys from several colleagues. One scored from 1 to 5, another from 1 to 10, and mass arrived as a raw measurement. When she combines them roughly, the two totals come out almost equal.

The trade-study-report skill in the Claude for Manufacturing plugin lists both situations among its edge cases. For scores on inconsistent scales, such as 1–5 against 1–10 against raw units, Claude normalizes them and shows the normalization. The comparison table then displays each cell's contribution (normalized score × weight) beside the raw score. For two options within noise of each other, Claude says so explicitly rather than presenting a false winner, so her reviewers would be told that the alloys are that close.